**Health-data consent dialog and Microsoft 365 work-account notice in Cowork**

The health-data consent dialog and the Microsoft 365 work-account notice were added to two Cowork flows in Claude Desktop v2.7032.0 (2026-09-22). They are shown before a connector is added, at both of these entry points: a connector suggested in a chat, and a connector picked from the suggested-connectors card. That release of the desktop app bundled Claude Code 2.1.280.